A nonprofit has stopped using its old mailing service, and its part-time tech volunteer wants to remove the key that Claude used for it in Slack. He asks whether removing it also kills the key itself.

It does not. Delete Bundle Credential, a Claude Tag endpoint in the beta Organization API, removes a credential from a Bundle, the package attached to Slack channels or workspaces:

```
DELETE /v1/organizations/claude_tag/bundles/{bundle_id}/credentials/{credential_id}
```

The call deletes the credential along with the access to hosts that it gave. Claude Tag stops sending it within about a minute, so the cutoff may not be immediate. The secret is not revoked at the service, which means the volunteer has to revoke the key at the mailing service as a separate step. He should confirm the identifier before sending, because a deletion cannot be undone.